A shell script can detect a failed Claude API request by checking for exit code 1 and reading stderr. The details there start with the request's method and URL and the status of the response, and continue with the response body. Because the whole report goes to stderr, a script that captures only stdout will miss it. This is how the `ant` CLI behaves when the API returns an error.